**Model switches after a flagged message on custom deployments**

After a message is flagged, Claude Code can switch to another model automatically. With version 2.1.312 (October 27, 2026), this behavior was extended to sessions whose model name Claude Code doesn't recognize, such as a custom deployment name. A user who doesn't want these automatic switches can disable them with one variable:

```
CLAUDE_CODE_DISABLE_REFUSAL_FALLBACK=1
```